**The federation issuer object**

A federation issuer object is an element of the `data` array returned by the Claude API's beta List Federation Issuers endpoint (`GET /v1/organizations/federation_issuers`). In the example 200 response, its `type` is `"federation_issuer"` and its `id` begins with `fdis_`. The object also has the fields `name`, `issuer_url`, `jwks`, `check_jti`, `max_jwt_lifetime_seconds`, `jwks_polling_disabled_at` and `poll_status`. An excerpt:

```json
{
  "id": "fdis_01SDCCSbTxrXDpWc1phhtcfK",
  "check_jti": true,
  "max_jwt_lifetime_seconds": 0,
  "name": "github-actions",
  "type": "federation_issuer"
}
```